**Windsor.ai for E-commerce is read-only, right? I assumed that it just pulls reports into Claude.**

No, it can make changes as well as report. The Claude marketplace listing for the Windsor.ai for E-commerce plugin says that it can update Shopify products and inventory, fulfill orders, create and end discounts, and manage collections and tags. On other platforms, the listing names updating Amazon listings and prices and updating WooCommerce. So by the listing's account, the plugin that answers a question about stock from Claude is also the one that can change a Shopify inventory figure or an Amazon price, working through Windsor.ai.